A video production tool has an assistant that launches slow processing commands on footage. Editors often want to send a correction while a command is still going, and the developer wants the assistant to read it and carry on with other work in the meantime.

The `async_tools` parameter in Claude Managed Agents is meant for this. Setting it to `{type: "enabled"}` when creating a session lets the agent keep working and read messages while its tool calls run. In the TypeScript SDK:

```ts
const session = await client.beta.sessions.create({
  agent: agent.id,
  environment_id: environmentId,
  async_tools: { type: "enabled" },
});
```

Three conditions matter. The setting is off when omitted, and setting it on new sessions is recommended. It is create-only, so an existing session that started without it cannot have it switched on. It also changes how the client answers tool calls, so the developer needs to review the code that sends those answers before enabling it.